**Making Claude's replies use the font you picked**

*So I changed the font in the Claude app and assumed that one choice covered everything, answers included. Now I'm not so sure. Doesn't a single font setting control it all?*

There are two settings, not one. Interface font sets the font of the Claude app's interface, while Response font decides whether Claude's responses use that same font. Response font has two options. Match interface makes the responses follow your Interface font choice, and Anthropic Serif displays them in Anthropic Serif. Look in Settings > Appearance, or Settings > General in the older Settings layout. In the refreshed look on Claude for iOS, the Response font choices are "Anthropic Sans" and "Anthropic Serif."